Claude Console (Claude Platform) organizations can call two of the three APIs that report Claude usage and cost. The Usage and Cost Analytics API (beta) and the legacy Usage and Cost API both accept an Admin API key, whose prefix is `sk-ant-admin01-...`, or another Admin API credential. The third option, the legacy cost and usage endpoints of the Claude Enterprise Analytics API, is not available to a Console organization.